A replacement encryption key for customer-owned storage on Amazon S3 is held to the same standard as an original one. In the Enterprise Frontier Safeguards beta on Claude Platform, with IAM roles you built yourself, the new key has to satisfy the key requirements for creating a bucket and KMS key using your own tooling. When you point the bucket's default encryption at it, before registering and activating the bucket again, identify it by its key ARN.